# Code review: fast mode in a Claude Code pipeline step

The pull request adds a nightly CI step and suggests that developers put `"fastMode": true` in their Claude Code user settings file. Fast mode is the configuration that lowers response latency on supported models at a higher cost per token.

```bash
claude -p "Summarize this project" --model claude-opus-5-5 --settings '{"fastMode": true}'
```

**Comment 1: this job doesn't need fast mode.** The command is a valid way to run one prompt on Opus 5.5 in fast mode, but nobody waits on a nightly summary. Batch processing, CI/CD pipelines, long autonomous tasks and cost-sensitive workloads are better served by standard mode. Fast mode earns its price in interactive work: live debugging, quick rounds of code changes, tight deadlines. Please drop the `--settings` value here.

**Comment 2: check the provider.** The description mentions moving the runners to Amazon Bedrock. Fast mode isn't available there, nor on Microsoft Foundry or Claude Platform on AWS; on all three, `/fast` reports "Fast mode is not available on this provider". The supported routes are the Anthropic Console API, Claude subscription plans with usage credits, and Google Cloud under its separate conditions.

**Comment 3: warn developers about the starting model.** Several of us default to Opus 5.6. On the Anthropic API, subscription plans included, having fast mode on changes where new sessions begin. If the account's default model or a saved `opus` alias points to Opus 5.6, then terminal, VS Code and Agent SDK sessions open on Opus 5.5 at fast mode pricing until the developer selects Opus 5.6. Background sessions behave differently: they remain on Opus 5.6 and run at standard speed.